**Q: On a long agreement, surely the important terms sit up front and the back pages are paperwork. Is reading the first 15 pages enough for the Small Business plugin's contract review?**

No. The contract-review gotchas file in Anthropic's Small Business plugin says that contracts over 20–30 pages often have their most dangerous terms at the back, in exhibits, schedules or "Order Forms." If a PDF is read only up to page 15, key terms are silently missed, with nothing to show that they were skipped. The file illustrates this with a 40-page MSA in which only pages 1–10 get read. Schedules A–D, starting on page 28, contain the IP assignment and the liability cap, yet the review yields a "clean" summary.